The Anthropic Console's Evaluate feature exposes Claude's understanding of the generation requirements for each variable in a prompt, that is, what Claude takes to be required when it generates values for that variable. Users can view this understanding and adjust it. Anthropic's July 9, 2024 announcement said that doing so gives finer-grained control over the test cases Claude generates.